# Design note: on-demand retrieval and caching for MCP-served skills

**Context.** Our host supports SEP-2640, the MCP Skills Extension proposal (created 2026-04-23, status Final, with the current MCP specification authoritative for anything changed since). Servers list skills through `skills/list`, and an entry's `resources` array gives the URI, digest and size of each file.

**Decision 1: no prefetching.** Hosts MUST NOT retrieve a skill's files before they are needed. That rules out downloads on connection, on listing and at approval. We fetch `SKILL.md` when the skill is loaded and a supporting file when it is read.

The reason is server load. The extension's limits apply to each skill separately and say nothing about how many skills a server may serve or a host must accept, so a listing can be arbitrarily large. If every connecting host downloaded everything, load would grow with the size of the catalog instead of with actual use.

**Decision 2: cache what we fetch.** Hosts SHOULD cache retrieved files, and digests keep validation cheap. When a cached file's digest matches the current entry, we serve it without another fetch. When it does not match, the file must be fetched again. One caveat applies: a cached copy is only as trustworthy as our certainty that its bytes have stayed unchanged since verification.

**Objection considered: does approval need the bytes?** It does not. Content-bound approval attaches the user's consent to the entry's `resources` set, not to downloaded content. A supporting file first read long after the user approved the skill is checked against that set at the time of the read, so lazy retrieval and content-bound approval work together.